The customer-support plugin's /kb-article skill, published in Anthropic's knowledge-work-plugins repository, proposes a category structure for knowledge base articles in which Troubleshooting and Billing & Account are two of the top-level categories. Troubleshooting is divided into Common errors, Performance issues and Known issues. Billing & Account also has three parts: Plans and pricing, Billing questions and Account management.